**`mkdir /workspace` fails on my Mac while I'm setting up a self-hosted Claude Managed Agents worker. Can I just set the workdir to `~/workspace`?**

You have the right directory, but the path must be written out. The failure happens because the macOS root volume is read-only, so `mkdir` can't create `/workspace` there. Create `~/workspace` in your home directory.

Don't hand the SDK the literal string `~/workspace`, since it doesn't expand `~`. Print the full path:

```bash
echo ~/workspace
```

Use the output wherever `/workspace` would have gone, such as the `workdir` argument of the Python SDK's `EnvironmentWorker`. Self-hosted workers are in beta, and the directory needs to exist before the worker starts.